**Q: Where are the signing credentials for Zoom Video SDK tokens supposed to come from, and what can't the token endpoint return? I'm following the Zoom plugin for Claude.**

They come from server config. The Video SDK Token Contract Test Spec, a reference file in the partner-built Zoom plugin in Anthropic's knowledge-work-plugins repository, lists this as the first of its required backend assertions: signing uses `ZOOM_VIDEO_SDK_KEY` and `ZOOM_VIDEO_SDK_SECRET`, both taken from the server's configuration.

A separate assertion covers the response, which must not expose secret material. The backend signs the token and returns the contract's required fields, `token`, `expiresAt` and `sessionName`, to the Android, iOS, macOS or Unity client without revealing secret material in that reply.